`runtimeClass.name` and `runtimeClass.create` are the two settings that point self-hosted Claude Managed Agents sandboxes at the `runc` RuntimeClass, the Kubernetes object for the standard container runtime. Add them to the sandbox values file, `cma-values.yaml`:

```yaml
runtimeClass:
  name: runc
  create: false
```

The `name` value identifies the class that you created. On Amazon EKS, setting `create` to `false` stops the chart from creating a class of its own.